**Q: My understanding is that every social studies lesson from `k12-lesson-plan-creation` has to put something visual on the student handout. Is that so?**

That's correct. Anthropic's `k12-lesson-plan-creation` skill requires at least one visual scaffold that appears concretely on the student page of every social studies lesson. Three kinds are named: the `source_card` excerpts themselves (reproduced passages from primary sources), a `fill_table` evidence organizer, or a timeline. The scaffold is registered in `shared` and pulled in via `from_shared`. That arrangement makes the same scaffold appear in the teacher's lesson plan too, with the teacher-facing rationale placed beside it.